Four months separate the two groups of current Claude models in how far their dependable knowledge extends. June 2026 is the limit for Claude Haiku 5.5 and Claude Fable 5.2, while October 2026 is the limit for Claude Sonnet 5.6 and Claude Opus 5.6. This date, through which knowledge is most extensive and reliable, is called the reliable knowledge cutoff. The broader range of data used is described by the training data cutoff, and on all four models it names the same month.